Progress updates are short notes that Claude writes between tool calls. Each one covers what Claude has found and what comes next. An app built on the Claude API can display them as a status line during tool use, which keeps users informed while Claude's reasoning itself stays hidden from view.